# True or false: five claims about EFS for customer traffic

Enterprise Frontier Safeguards (EFS) lets an approved company give its eligible customers access to supported Claude models, with safety data kept in a bucket that the company or the customer holds. Judge each claim before reading the answer.

**1. EFS for customer traffic has left beta on the Claude API.**
False. Its status is beta there and on the other four platforms that list support: Claude Models on Google Cloud (Anthropic managed), Claude Models on Google Cloud (Google managed), Amazon Bedrock (bedrock-runtime) and Claude Platform on AWS.

**2. The listed API changes from platform to platform.**
False. All five list one API, the Messages API.

**3. Claude Fable 5.2, Claude Fable 5.1 and Claude Fable 5 appear by name on four platforms.**
True. The Claude API, Amazon Bedrock (bedrock-runtime) and both Google Cloud offerings name them. Claude Platform on AWS is the exception, because it states "All models" and names none.

**4. Claude Sonnet 4.6 is supported on the Claude API.**
True. It is one of four Sonnet models listed for the Claude API and Claude Models on Google Cloud (Anthropic managed), next to Claude Sonnet 5.6, 5.5 and 5. Amazon Bedrock (bedrock-runtime) and Claude Models on Google Cloud (Google managed) list no Sonnet model.

**5. A company on AWS is restricted to the Fable family.**
False. The restriction to Claude Fable 5.2, 5.1 and 5 belongs to Amazon Bedrock (bedrock-runtime). For a model from another family on AWS, the platform to use is Claude Platform on AWS, which lists all models as supported in beta on the Messages API.